Which tunnel gets a new connector token is decided by the URL of the rotation request. The tunnel's ID, a string that looks like `tnl_...`, goes between `/v1/tunnels/` and `/rotate_token`. In the Claude API's Rotate Tunnel Token endpoint, this path parameter is named `tunnel_id`, and the endpoint has no other path parameter. Requests go to the Tunnels API, a research preview that needs `anthropic-beta: mcp-tunnels-2026-06-22` and can change with no deprecation period.

```
https://api.anthropic.com/v1/tunnels/$TUNNEL_ID/rotate_token
```